The skill orla-recipe-bank-request-reply, in the Orla Finance Ai Recipes plugin on the Claude marketplace, answers a request for information about activity on a business account. The request may come from a bank or from a payment provider. Its subject can be the source of funds, the purpose of a payment, a new beneficiary or supporting documents.